Stable on Claude Platform, the web search tool lets a supported model such as Claude Opus 5.6 (`claude-opus-5-6`) read real-time web content while it works on a request. Its answers can therefore cover information that appeared after the model's knowledge cutoff. In the Messages API, the real-time search results are returned in the API response, and the answer includes citations for the sources that were drawn from those results.